On the whiteboard of a ferry-timetable startup, the prompt is drawn as instructions on top, then the passenger's chat, with the schedule-lookup tools off to one side. The team uses this sketch to guess which edits force Claude to process the prompt again, and the guesses keep missing.

The sketch has the wrong order. The Claude API renders a prompt in this sequence:

1. `tools`
2. `system`
3. `messages`

Prompt caching matches on that rendered order. It is a prefix match, comparing exact bytes from the start up to each breakpoint (a block marked with `cache_control`), and a change invalidates everything after it.

For the ferry app, a changed tool therefore affects cached system text and cached conversation alike. An edit to `system` affects the messages behind it. A new passenger message appended at the end leaves the earlier prefix untouched.